Two engineers at a port authority both get "Connection to server failed. You can try again." after clicking **Connect** in Claude Desktop. One also saw an error page open in his browser. The other saw no such page. Their administrator, Wanjiru, wants to know whether they share one problem.

The difference helps her separate causes for this Claude for Government connector, which links Claude to the authority's MCP server. When the sign-in provider doesn't list the redirect URI in the registered app, the provider's own error page opens in the member's browser, so she checks the registration for the first engineer. When the device cannot reach the server's address, or another program is using the callback port, the member's `main.log` records the reason. She asks the second engineer for that file.